**Q: I'm switching a spend limit from weekly to monthly in Terraform. That's just an in-place edit with no gap, isn't it?**

It is not. On the Anthropic provider's `anthropic_beta_spend_limit` resource, neither `period` nor `scope` can be updated in place. Changing either one replaces the resource, and the order matters: Terraform deletes the old limit first and only then creates the new one. If the create step fails, neither limit is in place until your next successful apply. One way this happens is the API refusing the new `period`, which is possible because not every organization can use every period. In that case the weekly limit is already gone and the monthly one was never created.